Marcus leads a sales team at a furniture wholesaler and has a one-on-one with a rep tomorrow. He wants to walk in knowing where the team stands against its targets, which recent meetings matter, and what feedback the rep has received. His company tracks these things in Trainual.

The Trainual plugin for Claude covers both halves of his preparation. For the state of the team, it lets users pull goals, scorecards, meetings, and team updates. For the conversation about the rep's development, it lets users look up feedback, review cycles, and growth areas.

How much Marcus sees depends on his account, because access through the plugin follows his Trainual permissions. The plugin is listed on the Claude marketplace, where "Add to Claude" connects Trainual to Claude.